A program officer at a research foundation is asked by her board why unread papers should count as a real cost. She needs concrete examples of what goes wrong when scientists cannot keep up with what is published.

Anthropic's case study on FutureHouse, a nonprofit that builds Claude-powered agents for science, names three consequences of this literature bottleneck. Graduate students put off their research while they complete literature reviews that last months. Drug development teams repeat approaches that have already failed, without knowing it. Breakthroughs that would come from connecting different disciplines go undiscovered. The case study adds that the problem grew as biological techniques produced exponentially more data and publication volumes climbed steeply. The officer can cite these as the case study's claims about why FutureHouse was founded.